**To smoke-test my Claude Platform MCP tunnel I ran `curl https://<proxy>:8080` and got `wrong version number`. So TLS on the proxy is broken, right?**

No, that result is expected. The proxy's listener on that port is a plaintext WebSocket, and TLS takes place inside the WebSocket stream. An `https://` request from curl attempts TLS directly against the plaintext listener, which is why it fails with `wrong version number`. The error isn't a sign of a certificate or key problem.

To confirm that the tunnel works, send a request through it from a Managed Agent or from the Messages API. MCP tunnels on Claude Platform are in research preview.